The path, in the Claude Platform setup for offering Enterprise Frontier Safeguards (EFS), is a company's choice about who holds the key and the bucket. It must be chosen before setup starts, because step 3 (connect the bucket) and step 4 (create the workspace that has EFS on) depend on it. When all of the company's customers hold their own key and bucket, both of those steps are skipped.